Interrupted calls are a possibility in a Claude Enterprise MCP tunnel, the link between claude.ai and private Model Context Protocol (MCP) servers. The recommended preparation lies in the server's code: write long-running tools so that they are safe to repeat, meaning a second run does no harm. Anthropic's limits for MCP servers behind a tunnel cover interrupted calls.